Four pieces of information make a bug report good in the anthropics/claude-cookbooks repository: which file or notebook has the problem, how to reproduce it step by step, what was expected compared with what actually happened, and which environment the reporter used, given as Python version and OS. The checklist is set out in the Claude Cookbooks Issue & Contribution Guidelines.